A support engineer at a software company gets a report that Claude Code skipped a command the user swears they never denied. He needs to see how the permission step ended.

The `claude_code.tool.blocked_on_user` span in Claude Code's OpenTelemetry traces (beta) records this in two attributes. `decision` is `accept`, `reject` or `cancelled`; the last means Claude Code stopped waiting for a permission decision and didn't run the tool. For `accept` or `reject`, `source` says where the decision came from, such as `config`, `hook` or `user_temporary`. For `cancelled`, `source` says what ended the wait before any decision was made.

If he finds `cancelled` with `source` `user_abort`, a message needing immediate delivery interrupted the turn while the permission prompt or auto mode check was pending. One example is a user sending a queued message immediately during an auto mode check.